# Showing Claude's reasoning to users while a response streams

An application built on Claude Platform can give users something to read before the answer is ready. Thinking is the work that Claude does before it answers, and a streamed response can carry a summary of that work. The application displays the summary piece by piece as it arrives, and the answer follows. Anthropic's worked example of this pattern is titled "Streaming thinking summaries": it puts a summary of Claude's thinking on screen as it comes in, and then shows the answer.

## Label the text accurately

The text in a thinking block is a summary. A different model writes it from Claude's full thinking and keeps the key ideas. No value of the `display` setting returns the raw thinking, so a panel headed "Reasoning summary" describes its content better than one headed "Full reasoning".

## Know what the alternative offers

Setting `display` to `"omitted"` means that the API sends no thinking text ahead of a streamed answer, so the answer can start sooner. Cost does not decide between the two designs, because you pay for the full thinking with any `display` value. The choice is between visible reasoning ahead of the answer and an earlier start for the answer itself.

## Plan for turns with no thinking

With adaptive thinking, Claude determines for each request whether to think. A single conversation can therefore mix turns with thinking and turns without it. An interface that streams summaries should render a turn properly when there is no summary to display and only the answer arrives.